`CLAUDE_CODE_PROCESS_WRAPPER`, set to a corporate launcher's absolute path in Claude Code v2.1.208 or later, sends these processes through the launcher:

* the background service that `claude agents` and background sessions start on demand
* the terminal host and the Claude Code session in every agent view row, including the warm standby sessions the service keeps ready
* sessions that the service respawns after an update or a crash
* the relaunch Claude Code performs of itself to finish installing an update, including agent view's restart-for-update action

Windows ignores the variable, so none of these are wrapped there.